**Q: I expected five tool calls from my agent, got two, and now nothing more comes. My code replies once it has all five. Claude Managed Agents, async tools on.**

Your client and the server may be waiting on each other. In a Managed Agents session created with `async_tools={"type": "enabled"}`, the server can hold back a tool call until the client has answered other calls. The three that you expect might not arrive until the first two have answers, so collecting a full set before you reply can stall.

Drop the batching step. Handle each call when its event arrives, and send its answer as soon as you have it. You don't need the session to go idle first, since answers are accepted while it is `running`.